Root cause analysis should come before a fix, and Brendan MacLean wanted Claude to work in that order on the Skyline codebase instead of slipping into "guess and test" mode. He encoded this in a skill, a unit of an open format that supplies agents with capabilities and expertise. Triggering can be manual or automatic, and his most critical skills carry explicit conditions. "ALWAYS load when investigating bugs, failures, or unexpected behavior" is the condition written into the description of his debugging skill for Claude Code.